# Troubleshooting: Failures After Moving to the `anthropic` Python SDK 1.x

These entries cover code that ran on 0.x of the `anthropic` Python SDK and fails or behaves differently on 1.x.

**`ValueError` when constructing a Bedrock client.** `AnthropicBedrock()` and `AsyncAnthropicBedrock()` used to warn and fall back to `us-east-1`. On 1.x they raise when no region is configured. The lookup order is `aws_region=`, then `AWS_REGION` or `AWS_DEFAULT_REGION`, then the region configured for the boto3 session or `aws_profile`. Supply the region that the deployment really uses.

**Bedrock invocation metrics have disappeared from a stream.** Unknown event types are now skipped, and the one known case is the `amazon-bedrock-invocationMetrics` frame. Filters for it can be deleted, and consumers of it no longer get the data.

**A request raises on a header value.** Values of type `bytes` are rejected. Call `.decode()` on them first.

**Only one of two similar headers is sent.** Header names are merged case-insensitively, so a later entry replaces an earlier one that differs only in casing. Join the values with a comma under a single name.

**Reading a raw response breaks.** On results of `.with_raw_response`, write `.text()` for `.text` and `.read()` for `.content`, in sync and async code alike. On the async client, also `await` the calls `parse()`, `json()`, `text()` and `read()`. Annotations naming `LegacyAPIResponse` need replacing.

**Streaming through `parse` or sending raw bytes fails.** Use `messages.stream()` where `parse(stream=)` stood, and pass bytes through `content=` where `body=` was used. Any `isinstance` test against `Stream` has to be retargeted.

A type checker such as `pyright` or `mypy` flags nearly every missed call site once 1.x is installed.